**Borrowing precedents from other indications**

Precedent trials for a forecast sometimes lie outside the trial's own disease area, as when the same drug class ran phase 2 and phase 3 in a neighbouring indication. For that reason alone, the Clinical Trial Forecast skill in anthropics/life-sciences allows up to 2 extra indications, listed after the trial's own. To keep each pull in the hundreds, every entry carries a sufficiently specific ClinicalTrials.gov condition query called `ctgov_condition_query`. The list is stored in `project.json` as `registry.indications`.